**What is "remote control" in Claude Science, and why is it recommended?**

Remote control is the recommended way to connect a server or cluster to Claude Science (beta) in Claude. You set it up by running one command on the machine you want to connect, which must run Linux (including WSL) or be an Apple silicon Mac.

With remote control, code runs in a sandbox by default. The sandbox limits which files and sites the code can reach, which helps keep your machine and data safe. SSH, the alternative, runs shell commands without a sandbox.

Access has conditions. On Team and Enterprise plans, your admin needs to turn on remote control, and it isn't available to every organization yet. HIPAA organizations can't use remote control at all.